**Q: Our support agent needs to remember things between sessions, and we're deploying Claude Managed Agents on Claude Platform on AWS. Which environment type should we pick?**

Pick a cloud environment, the option in which Anthropic runs the sandbox. On Claude Platform on AWS, memory stores are usable only by sessions in a cloud environment, so a session in a self-hosted sandbox (where your own worker runs the tools) cannot use them. The same restriction applies on Claude Models on Google Cloud (Anthropic managed). An agent whose design depends on memory stores therefore has its environment choice made for it on those two platforms. Claude Managed Agents is in beta on both.